**Q: Could I ask Claude out loud what's in my inbox while I make coffee, or does voice mode only reach the web?**

On a paid plan, you can. Voice mode, the spoken conversation with Claude, can pull from your connected apps, including email, calendar, docs and Slack, without you leaving the conversation. Asking it to catch you up on today's email is a typical use. Before a customer call, you can have Claude brief you from your calendar and CRM, then afterward talk through how the call went and have it draft the notes.

Voice mode searches the web too, something it could already do before connected-app access arrived. Tool connections in voice mode are limited to paid plans.